**Two things an inference request must get right on Claude Platform on AWS**

Region and workspace both matter when calling Claude Platform on AWS for inference or for resources. A workspace belongs to a single AWS region and is accessible only at that region's endpoint: one created in `us-west-2` requires the `us-west-2` endpoint. The request also states its target workspace with a tagged ID, made of the prefix `wrkspc_` and an alphanumeric identifier, like `wrkspc_01AbCdEf23GhIj`. That ID is sent in the `anthropic-workspace-id` header.